**Tool reference: the ElevenLabs plugin in the Claude marketplace**

The ElevenLabs plugin lets Claude work with ElevenAgents, the voice and chat agents built in an ElevenLabs workspace. The tool names below all appear in its marketplace listing, and each begins with the prefix `agents_`. Here they are sorted by what their names refer to.

*Agents.* The tools for creating and managing agents include `agents_create` and `agents_delete`, along with `agents_create_branch`, `agents_create_draft`, `agents_delete_draft`, `agents_create_deployment`, `agents_create_test` and `agents_create_tool`.

*Knowledge base.* Six tools concern the knowledge base, which some names shorten to `kb`. Three are creation tools: `agents_create_kb_folder`, `agents_create_kb_text` and `agents_create_kb_url`. One, `agents_delete_kb_document`, is named for deleting a document. The remaining two are bulk tools, `agents_bulk_move_knowledge_base` and `agents_bulk_delete_knowledge_base`.

*Triage tickets.* Four tools have triage tickets in their names. The creation pair is `agents_create_triage_ticket` and `agents_create_manual_triage_ticket`. The comment pair is `agents_add_triage_ticket_comment` and `agents_add_triage_ticket_turn_comment`.

*Procedures, MCP servers and phone numbers.* These smaller groups are shown in the table.

| Subject | Listed tools |
|---|---|
| Procedures | `agents_create_procedure`, `agents_compile_procedures` |
| MCP servers | `agents_create_mcp_server`, `agents_delete_mcp_server` |
| Phone numbers | `agents_delete_phone_number` |

The spelling varies within groups. The knowledge base appears as `kb` in four names and in full as `knowledge_base` in the two bulk names. The procedure tools use the singular in `agents_create_procedure` and the plural in `agents_compile_procedures`.